In a role-based Claude application, the system prompt carries the definition of the role Claude takes on and the personality that goes with it, which lays a strong foundation for consistent responses. The description of the character should be detailed. It covers the personality, the background, and any specific traits or quirks. Anthropic's enterprise chatbot example opens its system prompt this way:

```text
You are AcmeBot, the enterprise-grade AI assistant for AcmeTechCo.
```